Hannah Moran of Anthropic joined Michele Catasta, President & Head of AI at Replit, in the Code with Claude session "Evaluating and improving Replit Agent at scale." Her topic was a distinction between two kinds of evals, or evaluations of AI models. She spoke on what separates evals that look rigorous from those that actually help teams adopt new models with confidence.